Tomasz coordinates bookings for a company that runs walking tours, and he spends much of the day away from his desk. He is comparing support tools and has a short checklist: a bot that can chat with customers, a way to track each request, some routine steps that run without him, and access from his phone.

Chatway's plugin listing in the Claude marketplace, "Omnichannel Customer Support - Chatway", names four things that Chatway's customer service helpdesk includes. They are a built-in AI chatbot, ticketing, automations and mobile apps. A helpdesk is software for handling customer requests, and ticketing means tracking each request as its own record.

Set against his checklist, the chatbot covers the bot, ticketing covers tracking, automations cover the routine steps, and the mobile apps cover his phone. The listing attributes all four features to the Chatway helpdesk itself.